**Do MCP skills work under `claude remote-control` server mode?**

Only in some setups. In Claude Code's `claude remote-control` server mode, skills provided by MCP servers aren't supported if any of these applies:

* You're on a Team or Enterprise plan.
* Claude Code is older than v2.1.349.
* The session wasn't one you started at claude.ai/code or in the Desktop or mobile app.

The v2.1.349 minimum for server mode is higher than the v2.1.331 that MCP skills need in general. The usual requirements still hold too, including a Fable model or Claude Opus 4.8, Sonnet 5, Haiku 5.5, or later.